**Worked example: pricing a Claude Sonnet 5 call**

Claude Sonnet 5 was listed in August 2026 at $2 per million input tokens and $10 per million output tokens. Take an illustrative Messages API call to that model whose `usage` block, which reports the billed token counts, reads:

```json
"usage": {
  "input_tokens": 780,
  "output_tokens": 41
}
```

At those dated rates, the arithmetic runs as follows:

```
780 input tokens × $2 per million = $0.0016
41 output tokens × $10 per million = $0.0004
total = $0.0020
```

Current rates are on Claude's pricing page.